**Q: Order of operations for an attendee join on Android, per the Zoom plugin's Meeting SDK example?**

The Android Join/Start Pattern, part of the partner-built Zoom plugin in Anthropic's knowledge-work-plugins repository, begins the attendee flow on the backend. First, the backend creates a short-lived SDK signature/JWT. Second, the app initializes the Meeting SDK and verifies that the init callback, which reports the result of initialization, came back as a success. Third, the app executes the join, passing a normalized meeting number together with the passcode. "Normalized" follows the pattern's guardrail that meeting identifiers are strings of digits. The join step comes after that init check in the numbered sequence.